**Q: Am I right that getting a card correct in the law-student plugin's flashcards skill only moves it up one level, not straight to mastered?**

Yes. The flashcards skill in the law-student plugin of Anthropic's claude-for-legal repository uses four Leitner-style buckets, or progress stages, in the order new → learning → review → mastered. Marking a card `right` during a drill moves it up exactly one bucket.

The skill also sets the next review date after a `right`, with an interval tied to the bucket:

| Bucket | Next review |
|---|---|
| new | +1 day |
| learning | +3 days |
| review | +7 days |
| mastered | +21 days |

So the gap between reviews lengthens from one day at the lowest bucket to three weeks at the highest.